Printing a Claude response while it is still coming in takes three steps in the Anthropic Python SDK: create a client, open a Messages API stream in a `with` block, and iterate over the text pieces.

```python
client = anthropic.Anthropic()

with client.messages.stream(
    max_tokens=1024,
    messages=[{"role": "user", "content": "Hello"}],
    model="claude-opus-5-6",
) as stream:
    for text in stream.text_stream:
        print(text, end="", flush=True)
```

Here the request goes to `claude-opus-5-6` with `max_tokens=1024`. The context manager comes from `client.messages.stream()`, and the loop reads from `stream.text_stream`.